# How to record the model and effort level from Claude Code hooks

Suppose you want a log of which model and effort level Claude Code used during a session. Hooks, the handlers that Claude Code runs on lifecycle events, receive both in their JSON input.

**1. Capture the starting model.** A `SessionStart` hook can receive a `model` field. Treat it as optional.

**2. Follow later changes.** Add a `PostModelSwitch` hook, which is the way to track the model as it changes mid-session. This event and `PreModelSwitch` supply `from_model` and `to_model` in place of `model`.

**3. Log the model on individual events.** From Claude Code v2.1.345, events such as `PreToolUse`, `PostToolUse`, `PermissionRequest`, `Stop` and `SubagentStop` include `model`, an ID such as `"claude-opus-4-8"` or `"claude-opus-4-6[1m]"`. When the hook fires inside a subagent, you get the subagent's model.

**4. Add effort.** On models with effort, `PreToolUse`, `PostToolUse`, `Stop`, `SubagentStop` and other events with a tool-use context include an `effort` object. Its `level` is `"low"`, `"medium"`, `"high"`, `"xhigh"` or `"max"`, and it reflects the setting when the hook runs, including a level from a skill, a subagent or `ultrathink`. The environment variable `$CLAUDE_EFFORT` holds the same level.

One Python command hook can serve all of these events:

```python
import json, sys

data = json.load(sys.stdin)
event = data["hook_event_name"]
if event == "PostModelSwitch":
    line = f"{event} {data['from_model']} -> {data['to_model']}"
else:
    level = data.get("effort", {}).get("level")
    line = f"{event} model={data.get('model')} effort={level}"
with open("/tmp/model-log.txt", "a") as log:
    log.write(line + "\n")
```

**5. Read the effort column carefully.** When the model lacks support for the level you picked, `level` reports the one that ran instead. After you change the level, the new value can show up in the log before it starts.